A bike-sharing operator has forty small services on GitHub, and its lone tooling engineer is tired of changing by hand which of them Claude may touch when colleagues ask for help in Slack. She wants to know whether a script could take over, and whether her company qualifies.

The Claude Tag API on Claude Platform covers this job. A Claude Tag Bundle gives Claude access to GitHub repositories wherever the Bundle is attached in Slack, and the API includes endpoints that read and replace a Bundle's repository lists.

Two conditions apply. Only Claude Enterprise organizations can use the Claude Tag API, so she should confirm first that the bike-sharing company is one. The API is also in beta, and its beta header is `experimental-claude-tag-2026-10-21`. In the Python SDK, the repository methods sit under `client.beta.organization.claude_tag.bundles.repositories`.